Kwame, a running coach, exported his Claude data and clicked the entry for a training tracker he had built as an artifact. The link wouldn't open in a browser where he was signed out. Artifacts in a Claude data export are links, and a link opens only when he signs in with an active Claude account that has access to the artifact. A link also won't open if the artifact is no longer available.

What he wants is a copy of his own. To get one, he opens the artifact in Claude and then exports or downloads it, if that option is available. The download or export may not include the artifact's saved data, so he checks what the copy holds before relying on it.